The one IT administrator at a property investment company maintains a list of the outside services that staff tools connect to. An underwriter has asked to add the Radix Underwriting plugin to Claude, and the administrator's question is simple: which address does it talk to?

The plugin's Claude marketplace listing gives the answer. The Radix Underwriting plugin includes a connector, also named Radix Underwriting, and that connector connects to this host:

```
underwriting-mcp.radix.com
```

The connector is the bundled server connection. The plugin's skills are written for the Radix Underwriting MCP server, and the plugin ships with the connection to that server included. The administrator records `underwriting-mcp.radix.com` in the list and notes that the name Radix Underwriting refers both to the plugin as a whole and to the connector inside it.